**Q: I'm building an internal dashboard in TypeScript. Where does the Anthropic SDK keep an organization's activity and usage data?**

Look under `client.beta.organization.analytics`. In the Anthropic TypeScript SDK, organization analytics is a beta resource, which is why `beta` appears in the call path. It is split into sub-resources such as `summaries`, `users`, `connectors`, `usage` and `costReport`, and they all work the same way: each exposes exactly one method, `list({ ...params })`, which issues a GET request to a path beneath `/v1/organizations/analytics/` and hands back a page-cursor type (a type whose name ends in `PageCursor`).

```ts
const page = await client.beta.organization.analytics.users.list({ ...params });
```

No `create`, `retrieve`, `update` or `delete` methods exist on these analytics sub-resources.